**Q: First time using the inline tools beta. Halfway through a travel chat I want to give Claude a currency converter. What do I send?**

Send the `inline-tools-2026-09-15` beta header, repeat the `tools` array exactly as your first Claude API request had it, and append one system message to `messages`:

```json
{
  "role": "system",
  "content": [{
    "type": "tool_addition",
    "tool": {
      "type": "tool_definition",
      "definition": {
        "name": "convert_currency",
        "description": "Convert an amount between two currencies.",
        "input_schema": {
          "type": "object",
          "properties": {
            "amount": {"type": "number"},
            "from": {"type": "string"},
            "to": {"type": "string"}
          }
        }
      }
    }
  }]
}
```

`definition` holds the complete entry you would otherwise put in `tools`: name, description and `input_schema`. The same pattern redefines an existing tool whose description or schema changed. Do not place the message directly after a paused assistant turn.